**Separating unattributed requests from non-request usage**

Measuring how many requests lacked an end customer's user profile ID requires excluding usage such as code execution container time, which isn't a request. In the beta Usage and Cost Analytics API, on the Claude API and Claude Models on Google Cloud (Anthropic managed), both kinds land where `user_profile_id` is `null`. Adding `product` as a second grouping and discarding rows with a `null` `product` isolates the requests. If no profile rows appear at all, the report may be omitting them. Verify another way, such as counting IDs in your logs or testing each code path with a malformed ID.